**Q: I'm on Claude's Free plan. A friend told me artifacts are only for paying users, so I can't get an interactive expense dashboard. True?**

Your friend is mistaken. Artifacts are standalone outputs that Claude shows in a window beside the chat, and many kinds are available on every plan, including Free. Claude can build a dashboard, a tracker you update each week, a flowchart, an interactive page or working code as an artifact right in the conversation.

The paid-plan features are Claude Design, Claude Slides and Claude Docs, and none of them is needed for those outputs. Try "Build an interactive dashboard that lets me input monthly expenses and see a breakdown." On Free, the resulting artifact stays with the conversation that created it.